**Verbosity test**

The verbosity test from Claude Academy's course on AI capabilities and limitations exposes an AI model's default toward long answers. The user asks a question, related to their own task, that has a one-sentence answer and notes how much text comes back. They then re-ask it with "Answer in one sentence." and compare the lengths. The gap between the two replies is the verbosity default at work.